**A structured AI course for scientists on Claude Academy**

A scientist who wants an organized program for bringing AI into research work, and who can spare roughly 3 hours, can find one on Claude Academy. Across 40 lessons, the program shows how to take an AI-fluent approach to scientific work. No completion badge is offered at the end. Its title is AI Fluency for Scientists, and it is in beta.